The marketing-campaigns skill for the merchant agent in anthropics/commerce-agents has a rule for attributed revenue, the revenue a marketing channel credits to itself. It tells Claude to report that figure as the channel's claim about what it drove. The skill also asks Claude to state this caveat where it would change the conclusion of a campaign review.